**New members start here** makes a seat tier the one that people start on when they join a Claude for government organization. It is available on self-managed tiers (created by the organization) and on Anthropic-managed tiers (set up by Anthropic). Turning it on for one tier turns it off for any other. Take care when turning it off: on a tier with a seat limit and a mapped group, doing so can move provisioned users who are in no mapped group to another tier.